Two setup pages for customer-managed encryption keys (CMEK) involve AWS KMS, so a developer whose key is stored there has to pick the right one. CMEK is the option in which Anthropic encrypts certain stored Claude data with the customer's own key. A look at the Claude Console sidebar settles the choice. If it displays **Account managed by AWS**, the page to follow is the one for Claude Platform on AWS.